Before he approves a colleague's work for release, engineering manager Daniel wants a second look at it. The application is built on the Claude Agent SDK, which Daniel knows less well than the rest of his stack, and he cannot easily tell whether the library is being used properly or whether the docs are finished.

The Agent SDK Dev plugin on the Claude marketplace includes verification agents, which are agents that check an application once it has been written. They examine a Claude Agent SDK application in four broad areas: correct SDK usage patterns, type safety, security practices and documentation completeness. Those areas include both of Daniel's doubts. To run the checks, he or his colleague asks Claude to "Verify my Agent SDK application" and receives a detailed report with recommendations.